# Worked example: adding a memory store to the Sentry triage Managed Agents quickstart

Suppose a user has the Sentry triage quickstart (`managed-agents/sentry` in anthropics/claude-quickstarts) running and wants to add a memory store resource.

**Starting point.** The project was provisioned by `./agents/setup.sh`, which needs ant 2.0 or later, `jq` and `uv`. That script saved the organization and project slugs in the ignored `sentry-config.json`, then created the agent, environment and vault with the line below and recorded their IDs in `claude-lock.json`. It runs `oauth_setup.py` when the vault lacks a credential for `https://mcp.sentry.dev/mcp`.

```
ant apply --yes agents environments vaults
```

**Step 1: look up the fields.** For setup and debugging requests, the quickstart's CLAUDE.md has Claude invoke the `/claude-api` skill first and then walk through the checklist in `./skill.md` in order. The skill loads the full Managed Agents API reference, memory stores included, and is the source of truth for any SDK call or resource file that Claude edits. Field names are not to be guessed.

**Step 2: add the file.** A new resource is one more file, here `memory_stores/<name>.yaml`. A second vault would be another `vaults/<name>.yaml`. The file is added to the `ant apply` line in `setup.sh`.

**Step 3: re-run setup.** Running `./agents/setup.sh` again publishes file edits as a new agent version and re-pins the deployment through `deploy.py`. Should `ant apply` print `refusing to apply`, Claude is to show the user the reason before reaching for `--force`.

**Step 4: use the ID.** The new ID lands in `claude-lock.json`. Code reads it with `lockfile_id()`, as `deploy.py` does.